An aquarium-care app answers hobbyists from a fish-species reference that a Claude prompt generates. The developer edits that prompt, regenerates the reference, and sees the test score rise by 3 points. He wants to know whether to keep the edit.

When an eval scores a generated artifact like this one, the `/claude-api hillclimb` workflow gives a specific yardstick: the spread across no-change rebuilds. These are fresh builds made from the same prompt, two or three of them, each scored identically before the loop of edits begins. That spread is the floor that the effect of a single edit has to clear.

Suppose his unchanged prompt yields references scoring 70, 74 and 75. The spread is 5 points, so a 3-point gain is within what rebuilding alone produces and does not count as evidence for the edit.